Priya runs operations at a small logistics firm and wants to teach Claude her weekly reporting routine. She has never written custom instructions for Claude and is unsure how to word or lay them out. What she wants to build is a skill, a set of custom instructions in a SKILL.md file that extends Claude for a specific task. The help she needs is the skill-creator skill, which walks a user through creating a well-structured skill. It asks clarifying questions, suggests ways to improve the description, and helps format the instructions properly. Priya can get it from the Skills repository on GitHub or use it directly in Claude.ai. Anthropic's guide "How to create Skills," dated November 19, 2025, calls skill-creator particularly valuable for a person's first few skills.